A quality engineer hears that code fixes may start arriving from an automated system. Before he adjusts his team's routine, he wants the steps in order and wants to know where a person comes in.

Anthropic's case study describes Sentry's Seer-to-PR workflow, where Seer is Sentry's AI debugging agent and PR means pull request. When an issue is detected, Seer queries source code and telemetry, drawing on errors, logs, spans and metrics, to build a comprehensive root cause analysis. Once it has a diagnosis, Seer hands it off to a Claude agent running on Claude Managed Agents. That agent plans a solution, implements the code change and creates a pull request.

The person enters at the end. The developer's job shifts from writing the fix to reviewing it: they receive a pull request that they can review, test and merge.